Every morning a cron job should turn wave and wind readings into a two-line surf report. The developer works in PHP and has started sketching curl calls plus a config file for the Claude API key.

Neither is needed, because Anthropic has an official PHP SDK. It is added with Composer, together with the Guzzle package:

```bash
composer require "anthropic-ai/sdk" "guzzlehttp/guzzle"
```

After that, the client class `Anthropic\Client` is created with no arguments:

```php
use Anthropic\Client;

$client = new Client();
```

The empty constructor works because the client finds its own credential. It reads `ANTHROPIC_API_KEY` from the environment, or uses another configured credential such as an `ant auth login` profile. For the surf report, the developer sets `ANTHROPIC_API_KEY` in the environment that the cron job runs in and drops the config file.